**Q: So this is past the pilot stage at DXC, with staff really using the Claude features? Who builds them?**

Yes, staff were using them at the time of Anthropic's case study. DXC Technology's insurance business has 14,000 employees, and the case study reported that thousands of them used the company's Claude-powered capabilities. DXC's field development engineers build those capabilities with Claude Code. That fits one of the criteria DXC set before choosing a model, which was production over pilots. By then the company had been building on the Claude Platform for about a year to create Assure, its orchestration platform for insurance.